**The retryDelay backoff in the Zoom plugin's RTMS example**

`retryDelay` controls reconnection in the manual WebSocket example for Zoom RTMS in the partner-built Zoom plugin (anthropics/knowledge-work-plugins). It begins at 1000 ms and doubles after each close, stopping at 30000 ms, a pattern called exponential backoff. A close with code 1000 counts as intentional and schedules no retry. The `error` handler only logs, since the connection will close and the close handler will then reconnect.

```javascript
let retryDelay = 1000;

ws.on('close', (code, reason) => {
  if (code === 1000) return;

  setTimeout(() => {
    reconnect();
  }, retryDelay);

  retryDelay = Math.min(retryDelay * 2, 30000);
});
```